The owner of a small advisory practice wants to hand the quarterly look at each client's investments to an assistant that works through the same steps in the same order every time. Claude for Financial Advisors is a plugin from Anthropic with ready-to-run workflows for Claude Cowork, which draw live data from the firm's existing tools through third-party connectors. Its portfolio-rebalance-review skill reviews a client or household portfolio end to end in a fixed sequence: performance, drift, analytics, model mapping, rebalance prep and finally a rebalance rationale memo. When the advisor asks for one, it adds a current-against-proposed comparison. Before relying on it, the owner should know its status: the plugin is a reference implementation, not actively maintained or monitored, and provided AS IS, without warranty.